The sprint board for a podcast research tool has a ticket called "write history condenser." The estimate covers a prompt, an extra model call and logic to boil down weeks of guest research into a paragraph or two.

That ticket can shrink considerably. With compaction in the Claude API, Claude writes the summary itself, on the server, and the summary replaces the conversation's older turns. The application needs no summarization code of its own.

What remains depends on which kind the team picks, and both are in beta. Compaction at a token threshold needs one parameter on ordinary requests. Compaction on demand needs a loop that requests the summary and swaps it in, using the `compact-2026-09-04` beta header and the top-level `compaction` parameter. Compaction on demand covers more common use cases, so it is the better first choice wherever it is available.